With no second profile to switch to, the profile from an `org:admin` sign-in would stay active in the `ant` CLI after you finish administering a Claude Console organization. To prevent that, log out of everything. This revokes the tokens on the server, and it also removes all profiles and all credentials from the CLI. The command for this case is:

```bash
ant auth logout --all
```